**A wait answer is a plain `tool_result`**

A wait answer, the reply to Claude's `wait` call in Claude API async tools, is an ordinary `tool_result` block in the next `user` message. It can't be a running result. Late results, the output of earlier async calls, go in that same message:

```json
{
  "role": "user",
  "content": [
    { "type": "tool_result", "tool_use_id": "toolu_02", "content": "A result arrived." },
    {
      "type": "tool_result",
      "tool_use_id": "toolu_01",
      "content": "227 passed, 1 failed: test_login"
    }
  ]
}
```

Here `toolu_02` is the wait call and `toolu_01` is the earlier call. The model must support async tools.